**One beta for both kinds of "what Claude is doing" labels?**

*Hi! I'm building a chat UI on the Claude API. I already send the beta for progress updates and assumed it covered thinking titles too, since both are `display` options. Does it?*

It doesn't. Each of those two values of the `display` field in `thinking` has its own beta:

| `display` value | Feature | Beta |
|---|---|---|
| `"updates"` | Progress updates | `thinking-display-updates-2026-08-18` |
| `"titles"` | Thinking titles | `thinking-display-titles-2026-12-01` |

For titles, then, send `thinking-display-titles-2026-12-01` along with `display` set to `"titles"`. Plan your UI around two limits of that value: only streaming requests get thinking titles, and not every thinking block gets one.